Enterprise Frontier Safeguards (EFS) is a beta offering. A company that uses it on Claude Platform, Claude Platform on AWS, or Claude Models on Google Cloud (Anthropic managed) does so under its agreement with Anthropic. Examples of the terms in that agreement are the Internal use only terms, the Commercial Terms of Service, and the Service Specific Terms.